# Self-test: Claude Tag API credential updates and SDK field names

These exercises cover Bundle changes in the Claude Tag API, a beta available to Claude Enterprise organizations.

**1. A handler assumes that every credential error has status `400`. Which codes does it miss?**
It misses `credential_already_exists` and `credential_host_in_use`, which use `409`, and `create_outcome_unknown`, which uses `503`.

**2. A Go program adds a host to a credential so that it matches more requests, and gets `credential_auth_required`. What changes in the resend?**
The secret goes in `Auth`, the Go and C# spelling of `auth`. The same `400` error appears when an update changes another field of `auth` and omits the secret.

**3. An update moves credential A onto the `allowed_hosts` and `path_prefixes` of credential B, and fails with `credential_already_exists`. What does A cover now?**
It covers its old hosts and paths.

**4. After reading B, which might hold someone else's unrecoverable secret, you decide that A's secret should replace it. How?**
If the types are the same, update B with A's secret and settings, set each unused optional field to `null`, and delete A if you wish. If the types differ, delete B, which can't be undone, and resend the request, knowing that another error can still refuse it.

**5. How are the Bundle's repository lists spelled in C#, Go, Java and PHP?**
In C# and Go, the write access list `repositories` is `Repositories` and `read_only_repositories` is `ReadOnlyRepositories`. Java and PHP use `readOnlyRepositories` for the read-only list.